**Variables and variable groups in the Zoom Contact Center API**

`/contact_center/variables` lists variables with GET (`variables`) and creates one with POST (`createVariable`) in the Zoom Contact Center API. A single variable is read, updated or deleted at the path that includes its `variableId`. Variable groups repeat this layout one level down, with a `groups` collection for listing and creating and a per-group path for reading, updating and deleting.

```
GET, POST          /contact_center/variables
GET, PATCH, DELETE /contact_center/variables/{variableId}
GET, POST          /contact_center/variables/groups
GET, PATCH, DELETE /contact_center/variables/groups/{variableGroupId}
```